**Q: idea-generation skill, anthropics/financial-services. Workflow, start to finish?**

There are five steps. First, the skill has Claude define the search criteria by asking the user for parameters such as direction, sector and style. Second come quantitative screens, which filter stocks according to the chosen style. Third is a thematic sweep, which researches a theme and identifies its beneficiaries when the ideas are thematic. In the fourth step, each idea that passes the screen is presented with metrics, a thesis, key risks and suggested next steps. The fifth step delivers the output, which includes a shortlist of 5-10 ideas and a prioritized list of which ones to research first.